**The `gh` CLI in Claude Code cloud sessions**

GitHub's `gh` CLI is pre-installed in Claude Code cloud sessions. It reads `GH_TOKEN` automatically, so running `gh auth login` is unnecessary. For a GitHub operation that the built-in GitHub tools don't cover, ask Claude to call the REST API with `gh api`. Subcommands built on REST also work, for example:

```bash
gh workflow list
```

The GitHub proxy rejects subcommands that use GraphQL, such as `gh pr` and `gh issue`.